The Pricing page in the Claude Platform docs is where the complete pricing for Claude is published. Beyond base token prices, such as $4 per million input tokens and $20 per million output tokens for Claude Opus 5.6, Claude Platform pricing includes batch discounts and prompt caching rates. Its address is https://platform.claude.com/docs/en/about-claude/pricing.